# Decision guide: one Google Cloud project or several for Managed Agents?

This guide is for teams running Claude Managed Agents, a beta feature, on Claude Models on Google Cloud (Anthropic managed), where Google Cloud IAM governs access.

**The question to ask:** do all your vaults (stores of credentials for agents) and workloads have the same trust level?

| Situation | Layout |
| --- | --- |
| Workloads differ in trust level | A separate Google Cloud project for each level |
| Vaults differ in trust level | Separate Google Cloud projects for those vaults |
| You hoped to limit a role to one workspace | Put that workload in its own project, since the role spans all of a project's workspaces |

**Why workspaces are not enough here.** The general Managed Agents advice is to keep workloads of different trust levels in separate workspaces and limit each workload to one of them. On this Google Cloud platform, that boundary does not come from the role grant. When you grant an IAM role, it takes effect in each workspace that the project contains. Adding another workspace inside the same project gives you no narrower grant.

**A sample decision.** Suppose an experimental research agent and a production agent that edits records are both planned. The production vault holds a key that the experimental workload should never reach. If both live in one project, the role given to the experimental workload also applies to the workspace with the production vault. Creating a second Google Cloud project, and keeping the production vault and workload there, provides the separation.